Threading a Claude API conversation, which means using a message thread so that follow-up calls omit messages already sent, improves time to first token (TTFT) as observed from the client. The improvement applies from the second call onward. Nothing changes about what the model reads: it still takes in the entire conversation, and the thread itself caches nothing. For that reason prompt caching stays on, and the thread's benefit is measured as an addition to caching.